**Q: I thought ChEMBL in Claude was purely for bench chemistry lookups. Is it any use for sizing up competitors or finding new uses for existing drugs?**

It covers those jobs too. The ChEMBL connector in Claude supports competitive intelligence and drug repurposing, where the aim is to analyze a therapeutic landscape and identify repositioning opportunities. Sample prompts:

- "What are all the approved drugs for treating hypertension? Show their mechanisms of action"
- "Find the mechanism of action for pembrolizumab and identify all other compounds targeting the same protein"
- "Search for approved oncology drugs that also show bioactivity against inflammatory disease targets"

The first maps the approved drugs for a disease, the second finds compounds that share a target, and the third looks for repurposing candidates.